The backend of a restaurant booking app is entering a code freeze. Its maintainer wants Claude to keep reading `acme/api` when asked in Slack, but to make no edits for now.

In a Claude Tag Bundle, which gives Claude GitHub repository access wherever it is attached in Slack, this means moving the repository from the write access list to the read-only list. With the Claude Tag API (beta, Claude Enterprise organizations only), send both lists in one update request. Using the Python SDK:

```python
client = anthropic.Anthropic()

result = client.beta.organization.claude_tag.bundles.repositories.update(
    "capp_011CZkZjLP1cWxj5EtMmdgbq",
    repositories=["acme-labs/*", "acme/web"],
    read_only_repositories=["acme/api", "acme/docs"],
)
```

The two lists can't overlap. If an `owner/*` entry, which covers every repository the GitHub App reaches in an organization, also covered the repository, the maintainer would have to replace that entry too. Here `acme-labs/*` belongs to a different organization than `acme/api`, so it stays.